**`state` as the signal that Anthropic doesn't send**

`state` is the field of an organization webhook endpoint (Claude API, beta) that reads `enabled` or `disabled`, and you have to look at it yourself. Anthropic doesn't notify you when it disables an endpoint. It is equally silent when it drops an event or skips one because the endpoint is disabled. Every catch-up on missed events therefore starts by confirming that `state` is `enabled`, and continues with the resources behind each group of events that you use.